On Argo CD, automated sync must be turned off before you stop a Claude Enterprise MCP tunnel stack during removal. Argo CD and `kubectl apply` installs then use the Helm commands, leaving out `helm uninstall` and the `&&` before it:

```bash
kubectl -n mcp-tunnel scale deployment/mcp-tunnel --replicas=0
kubectl -n mcp-tunnel wait --for=delete pod --timeout=330s \
  -l app.kubernetes.io/instance=mcp-tunnel,app.kubernetes.io/component=gateway
```

When the pods are gone, an Argo CD install is finished by deleting its Application. A `kubectl apply` install is finished by deleting the resources in its manifests from the cluster.